A real estate analytics service asks Claude Fable 5.1 for long neighborhood reports at the `xhigh` effort level. The developer estimated the length of a typical report and set `max_tokens` slightly above it. Some reports now stop partway through a table.

The estimate left out the thinking, which is the reasoning Claude Fable 5.1 does before its reply. Reasoning and reply count toward one limit, and when that limit is reached before the reply finishes, the user gets a cut-off response. At `xhigh` and especially `max` effort, Claude Fable 5.1 can think for longer, and on a long deliverable it might draft much of the content in its thinking first.

Size `max_tokens` for the thinking plus the reply, not for the expected reply alone. A note at the end of the user message, telling the model about the shared limit and not to draft twice, also makes the thinking much shorter on prose and code requests.